A text file called "prompts" sits on Noor's desktop. Whenever she finishes a feature, she copies the same long set of release-note instructions from it and pastes them into Claude Code.

A skill does this job better. In Claude Code, a `SKILL.md` file placed in `.claude/skills/<name>/` becomes a reusable prompt, and typing `/name` runs it as a slash command. Noor chooses the name `release-notes` and moves her instructions into this file:

```
.claude/skills/release-notes/SKILL.md
```

From then on she types `/release-notes` to run the prompt, and the desktop file is no longer needed. The name in the path is the name she types after the slash. If she prefers not to create the file by hand, she can describe the skill and ask Claude to make it for her.